**`connector-call-shapes.md` in the small-business plugin**

`shared/connector-call-shapes.md` is a file in Anthropic's small-business plugin, kept in the GitHub repository anthropics/knowledge-work-plugins. It is one table, shared across the whole plugin, with a row for each connector tool whose call fails on the obvious parameter shape and works with the right one. The file states that none of these cases is a bug: each is a shape the connector requires and the tool description does not make obvious. It instructs Claude to read a connector's row before making the first call to that connector.